Four to six bullet points present the strengths of an unnamed company in a one-page sell-side teaser. Six themes are listed for them: how the company leads or is positioned in its market, the quality of its revenue (recurring percentage, retention, diversification), its growth profile and trajectory, its margins and their room to expand, the strength of management, and strategic value or synergy potential. Those bullets form the Investment Highlights part defined by the teaser skill, in the Investment Banking plugin of Anthropic's GitHub repository anthropics/financial-services.